In an organization where an admin controls plugins, a Claude Cowork user may find that the plugin suggested for week-ahead prep hasn't been made available yet. That doesn't block the work. The user can leave out the install step and paste the prompt that asks Claude to review next week's calendar, gather context and draft agendas. The plugin in question, Productivity, is a convenience and not a requirement.